**How does Trussi AI handle authentication and access control? I want to know what Claude can reach once someone connects it.**

According to its Claude marketplace listing, the Trussi AI plugin signs users in with OAuth 2.0 with PKCE, and "Claude only sees data your account already allows." The listing says every request is account-scoped and capability-checked, exactly as in the Trussi app, so a request through Claude faces the same checks as one made in the roofing CRM itself. Read and write are separate scopes, meaning separate grants of access, and the user approves them when connecting. These are the listing's own claims about the plugin.